`cma-with-egress` matters to anyone who replaced the sandbox image in self-hosted Claude Managed Agents with one they built. When the egress gateway is on, that custom image has to launch the worker through `cma-with-egress`. The gateway, `cma-egress`, is the proxy between sandboxes and the internet, and it is off by default, so the requirement begins when you enable it.